**The `claude_project_document_deleted` activity type**

`claude_project_document_deleted` is an activity type in the Claude Compliance API feed returned by `GET /v1/compliance/activities`. It records that a document was deleted from a Claude project. The activity includes two string fields: `claude_project_document_id`, the tagged ID of the deleted document (for example "claude_proj_doc_01HX..."), and `claude_project_id`, the tagged ID of the project it was deleted from (for example "claude_proj_01HX...").